The service desk manager at a city transit agency is tired of typing names into "who to call" lists by hand, and he wants each written procedure tied to the kinds of tickets it relates to. Anthropic's Operations plugin covers both wishes in its `/runbook` skill, on one condition: an ITSM connector, which the skill writes as the placeholder `~~ITSM`, has to be connected. In that case the skill tells Claude to do two things. It should link the runbook, a step-by-step procedure for a recurring task, to related incident types and change requests. It should also auto-populate escalation contacts from on-call schedules. In the skill's template, contacts appear in the Escalation table, whose columns are Situation, Contact and Method. If no ITSM tool is connected, `/runbook` works standalone from the context and details he supplies.